The Claude Managed Agents API is the part of the openshell-policy reference (`managed-agents/self-hosted-sandboxes/openshell-policy` in `anthropics/claude-quickstarts`) that runs at Anthropic. It handles agents, sessions and the agent loop, and it never runs agent code. Its counterpart on the operator's sandbox host is `start.sh`, which runs the poller from the `../openshell` quickstart. That poller claims sessions from the worker environment using the environment key, and `start.sh` runs it with this setting:

```
ON_WORK_HOOK=dispatcher/hook.sh
```